**Q: How do webhooks get sent from an MCP events server, and can a client ask for whatever subscription lifetime it likes?**

In the non-normative SDK guidance of SEP-3415, the MCP Events Extension (created 2026-10-05), webhook mode produces events with the same two patterns as push: the SDK polls your check function, or you emit events directly with `server.emit()`. In place of writing to a stream, the SDK POSTs events with HMAC signatures to the subscriber's callback URL.

Each subscription has its own TTL (time to live), granted within a cap that the server configures. The Python example sets a 30-minute cap:

```python
server = MCPServer(
    webhook_ttl=timedelta(minutes=30),
)
```

A client can suggest a TTL, but the suggestion is clamped to at most that value, so this server never grants more than 30 minutes.